**Q: Am I right that Hostinger Connector does more than deploy? I heard Claude can look up a domain name and change DNS with it.**

That's correct. Beyond deployments, the Hostinger Connector plugin lets Claude search for domains and register them, edit DNS records and snapshots, and check build logs. All of this is done from Claude Code through Hostinger's remote MCP server. For a DNS change, you describe the record in ordinary language; the plugin's listing gives "create an A record pointing example.com to 1.2.3.4" as an example. Domains & DNS is one of the service areas the plugin names, alongside others such as Websites, WordPress and VPS.